Starting a session in Claude Managed Agents takes two requests in a fixed order, because every session points to an agent that has been created beforehand. The session body below refers to `agent_abc123`, so that agent must exist by the time the body is sent:

```json
{
  "agent": { "type": "agent", "id": "agent_abc123", "version": 1 },
  "environment_id": "env_abc123",
  "async_tools": { "type": "enabled" }
}
```

Under the `managed-agents-2026-04-01` beta, the developer obtains that ID from the first request, `POST /v1/agents`. Only afterward does the second request, `POST /v1/sessions`, start the session.